Check the Go SDK version before writing a version-pinned Claude Managed Agents session (beta). Pinning means sending the agent's version together with its ID, instead of the bare ID string used with `OfString`. Both values go in `anthropic.BetaManagedAgentsAgentParams`, which is placed in an `anthropic.BetaSessionNewParamsAgentUnion`. A project on 2.16.0 or an older release has to write the union field as `OfBetaManagedAgentsAgents`, while later releases name it `OfBetaManagedAgentsAgent`, as below.

```go
session, err := client.Beta.Sessions.New(ctx, anthropic.BetaSessionNewParams{
    Agent: anthropic.BetaSessionNewParamsAgentUnion{
        OfBetaManagedAgentsAgent: &anthropic.BetaManagedAgentsAgentParams{
            ID:      agent.ID,
            Version: anthropic.Int(agent.Version),
        },
    },
    EnvironmentID: environment.ID,
})
```